The `SME VERIFY` tag appears in the `matter.md` template that the `/matter-intake` skill of the litigation-legal plugin (anthropics/claude-for-legal) writes for each new matter. It is attached to the initial theory, the paragraph giving our story, their story, the pivot fact and the initial posture. The tag reads:

```
[SME VERIFY — theory at intake is a working hypothesis; confirm with outside counsel before any filing or material communication that assumes this framing]
```